Claude Duet for Mac accepts three sign-in methods: Google, an email address, or an organization's single sign-on. Users must be 18 or older, and macOS may ask to share the user's age range before sign-in. The email method works with a code. The user clicks "Sign in" in the email that arrives, a page opens showing a six-digit code, and the user types that code into Claude Duet.